**Decision guide: will supplier-quote-request proceed, block or wait?**

In Anthropic's Claude for Manufacturing plugin, the `supplier-quote-request` skill builds a request for quote (RFQ) for suppliers. Whether it moves ahead depends on these questions.

**What triggered the request?** Three origins are accepted: a direct request to source a part; an approved supplier-caused nonconformance flag from the `root-cause-capa` skill; or an outside process or bought-in item on a quote, passed from `quote-build`, `rfq-to-quote` or the estimator as an inquiry reference, line and operation.

**If the trigger is a supplier-caused flag, has it been approved?** If not, the skill blocks. Its reasoning is that a supplier-caused determination is a commercially significant claim, so a human owner is needed before any sourcing action starts. The unapproved flag is reported as a finding that needs an owner and is not acted on.

**Does the flag carry a `part_revision`?** Without one the skill blocks, because the revision check cannot clear.

**Does the drawing revision match the item master in the plant's ERP system?** A mismatch is the first of two hard stops, and it blocks the request.

**Is any technical data ITAR or export-controlled?** Restricted data of this kind is the second hard stop. It blocks before the package is assembled, not merely before it is sent.

**Has the buyer released the package?** If nothing above blocks, the skill assembles the package and then waits at the first of two human gates until the buyer releases it.

**Has the buyer sent the emails?** At the second gate, the skill has written one email draft per supplier. Sending them is the buyer's act, and nothing is sent by the skill.